**Q: There's a staging tier in the re:Invent 2025 coding agent demo where I can try changes first, right?**

There isn't. Anthropic's riv2025-long-horizon-coding-agent-demo repository has effectively one environment, `reinvent`, which is production, and it has no staging or dev tier. Local runs are possible with this command:

```bash
make launch-local
```

That target follows a different code path and doesn't use AWS Bedrock AgentCore, the runtime that hosts the deployed agent. The Makefile does have an `ENVIRONMENT` variable. It sets the suffix of the CloudFormation stack name and affects the paths of secrets in Secrets Manager.